"Google managed" and "Anthropic managed" are the labels that tell apart two Claude offerings on Google Cloud. In full, Anthropic's docs call them "Claude Models on Google Cloud (Google managed)" and "Claude Models on Google Cloud (Anthropic managed)". The first name refers to Claude on Vertex AI. Any feature status given for Vertex AI, such as message threads being unsupported there, describes the Google managed offering. The Anthropic managed offering has its availability covered separately, so a Vertex AI status should not be read as an answer for it.